**Q: Our organization accepted the legal terms when we turned on a connector last time, so my script should be able to enable the next one through the Claude API, shouldn't it?**

It can't, if the beta Organization API answers with `legal_attestation_required` (HTTP status 400). That error means the organization must accept legal terms each time it enables a connector, so an earlier acceptance doesn't carry over. Only a signed-in owner can accept the terms, which is why the connector cannot be enabled through the API.

The way forward is for an owner to enable the connector in claude.ai. An owner who does so approves the Connector Request.